A game studio's tools programmer, Hye-jin, works in a large repository, but nearly all of her tasks touch the level editor and its asset importer. She wants Claude Code to learn the project, and she worries that a general survey will pass lightly over the two areas that matter to her.

The `/init` command in Claude Code handles this. Running `/init` makes Claude Code scan the codebase and summarize its structure, dependencies, commands and coding patterns in CLAUDE.md, a file that Claude reads automatically in later conversations. When running `/init`, a developer can add special directions naming the areas that Claude should focus on. Hye-jin runs the command and includes a direction asking Claude to concentrate on the level editor and the asset importer, so the scan pays attention to the code where she spends her days.